**`SimpleDirectoryReader` for local images**

`SimpleDirectoryReader`, imported from `llama_index.core`, is the LlamaIndex loader that the Claude Cookbook notebook "Multi-modal" (March 2024) uses to read image files from disk in Python. The notebook passes a list of file names as `input_files` and calls `load_data()`. The result, stored as `image_documents`, is what gets handed to `AnthropicMultiModal`, LlamaIndex's class for image understanding with Claude.

```python
from llama_index.core import SimpleDirectoryReader

image_documents = SimpleDirectoryReader(input_files=["prometheus_paper_card.png"]).load_data()
```